A small company sells scheduling software to dental clinics, and its lead developer wants one model for a support assistant that must answer quickly without giving shallow replies. She also has to tell her manager how long the integration can run before the team is forced to move.

Claude Sonnet 5.6 fits the first need, since Anthropic describes it as the best combination of speed and intelligence. On the Claude API she selects it with the model ID `claude-sonnet-5-6`.

The planning question has a concrete answer too. Claude Sonnet 5.6 came out on December 21, 2026, and its status is Active (latest). Retirement will happen no sooner than December 21, 2027. That date is an earliest bound, so she can tell her manager that the model stays available at least until then, a full year after its release.